Claude became the only model in production for Shortcut, the spreadsheet tool from Fundamental Research Labs, after the lab tested multiple model providers against its benchmark pipeline. A key factor was how little adaptation Claude required. Other models needed rounds of prompt engineering and benchmarking to work around model-specific behavior, while swapping in Opus needed none. Nico Christie, who leads Shortcut, said in Anthropic's case study on Shortcut's use of Opus 4.6, "There's very little Claude-specific prompting we have to do."